For a video rendering studio's pipeline agent, the developer wants two things at once: the agent should keep what it learns between jobs, and its sessions should run on the studio's own hardware.

With Claude Managed Agents on Claude Models on Google Cloud (Anthropic managed), these two wishes conflict. Memory stores (beta) and self-hosted sandboxes (beta) are each available on the offering, but memory stores aren't supported in self-hosted sandboxes there. A session that uses a memory store has to run in a cloud environment.

So the developer chooses per session. Work that depends on a memory store goes to a cloud environment; cloud sandboxes (beta) are supported. Work that must stay on studio hardware runs in a self-hosted sandbox without a memory store, and it needs a custom worker, since the pre-built self-hosted workers don't support this offering.